A middle school science teacher gets a lesson plan whose ideas are excellent. It also runs far too long, mixes her answer notes into the pages meant for students, and lacks the worksheet it mentions. She cannot use it tomorrow.

The Output/Formatting bucket, marked `O`, in the rubrics of Anthropic's k12-teacher-skills repository scores problems like these. Its criteria evaluate the artifact itself: correct file structure, appropriate length, teacher- versus student-facing separation, universal design features, and teacher rationale notes.

The evals README gives the reason these criteria exist: a pedagogically strong lesson plan that is too long, confusingly formatted, or missing student materials has limited real-world utility. Since criteria in these rubrics score independently, her lesson could pass Pedagogy criteria and still fail specific Output criteria for its length and its mixing of teacher and student pages.